**Server certificate requirements for MCP Tunnels**

The server certificate is what the MCP Gateway presents during the inner TLS handshake in MCP Tunnels (private beta). It is not uploaded to Anthropic. When issued through an organization's own PKI, it must:

- be signed directly by a CA registered on the tunnel;
- have an AuthorityKeyIdentifier matching the CA's SubjectKeyIdentifier;
- include a SAN DNS name matching `<route>.<tunnel-domain>` (`*.<tunnel-domain>` covers all routes);
- include `serverAuth` if ExtendedKeyUsage is present;
- be within its validity period;
- use RSA 2048-bit or ECDSA P-256 or larger, with SHA-256 or stronger.